Mei merged her bot configuration ten minutes ago and wants proof that Claude will act on dependency updates before she tells the rest of the web team it's ready.

She can test PR Steward, the Claude feature that pushes fixes to pull requests, with a single comment, but timing matters. If the repository had no `steward:` block in `.claude/skills/steward/SKILL.md` until now, she waits up to an hour after the block reaches the default branch.

Then she picks an open pull request from the listed bot that isn't a draft and has auto-merge off. From an account with write access, she comments:

```text
@claude steward
```

Two signs confirm that the setup works. The `claude-pr-steward-watching` label appears on the pull request, and so does a comment headed **Claude PR Steward**.